**`MessageStream#headers` and `MessageStream#status` (Anthropic Ruby SDK)**

`headers` and `status` expose the HTTP side of a streaming request in the Anthropic Ruby SDK. Both are methods of the `MessageStream` returned by `client.messages.stream`. `headers` returns the HTTP response headers, which give access to rate limit information, request IDs and other metadata. `status` returns the HTTP status code.

```ruby
stream = anthropic.messages.stream(
  max_tokens: 1024,
  messages: [{role: :user, content: "Say hello there!"}],
  model: :"claude-sonnet-5-6"
)
p(stream.status)
p(stream.headers)
```